**What users see when `disableNonessentialServices` is `true`**

`disableNonessentialServices`, when set to `true` in the managed configuration of Claude Desktop on third-party (3P), changes several things on screen. Connectors and websites get generic icons. Videos in slide decks don't play. Where an MCP App widget (an interactive widget from a connector) would appear, the conversation shows "There was a problem displaying content from" followed by the connector's name. HTML files that Claude creates in the Claude tab still open in the app as working pages. In Claude Desktop 20.3155.0 or later, React files created there also open as working pages, shown without Anthropic's preview page.